**Why a voice module breaks every `tau2 run` on Python 3.13**

On Python 3.13, which removed `audioop` from the standard library, every `tau2 run` in tau2-bench fails until the `audioop-lts` backport is present. The cause lies in the base imports, as traced in `TAU_BENCH_SETUP.md` from Anthropic's "Picking the Right Model" workshop. The chain starts at `tau2.cli`, passes through `runner`, `evaluator` and `agent.base.streaming`, and ends at `voice.utils.audio_preprocessing`. That last module, whose full name is `tau2.voice.utils.audio_preprocessing`, has an unconditional import of `audioop`.